**What has to happen before a corrected MCP tunnel value goes live**

Nothing is applied until the certificate and the hosts are ready, if your Claude Enterprise MCP tunnel runs with a server certificate that you supplied. You begin by comparing that certificate with the correct domain, and a failed check means renewing it for that domain. Added Docker Compose hosts that hold a wrong domain or ID are fixed next. Applying the change, in the cluster or on the hosts affected, is the last of the four steps on the own-server-certificate path. Research preview tunnels below release 3.0.0 are excluded.